To let people with no technical background automate their workflows through a chat conversation with an AI, a small European software company named Agemo built a platform on Anthropic's Claude Platform. Users of that platform create their automations in conversational AI chat. The product is called CodeWords, an AI workflow automation platform for non-technical users.